**Member defaults and how `configs` overrides them**

`configs`, on Claude's `computer_toolset_20260801` entry, is an object whose keys are member names, a member being one desktop action such as `scroll` or `zoom`. Under each key you can set `enabled`, whose default is `true`, and `defer_loading`, the tool search setting, whose default is `false`. Those defaults cover all 17 members, with no exception for `zoom`. Only listed members change. In this entry `zoom` is off and the other 16 stay as they were:

```json
{
  "type": "computer_toolset_20260801",
  "configs": { "zoom": { "enabled": false } }
}
```